**`main.log` and managed MCP server sign-in errors**

`main.log` is the file in Claude Desktop's logs directory, on the user's own device, that records errors from sign-in to a managed MCP (Model Context Protocol) server, meaning a server that an administrator configured for the organization. Sign-in error messages appear either in this file or in Claude Desktop itself. For a network-related connection failure, look for the `[error]` line that contains the server's name and the word `failed`. An HTML block page from the network starts at that line, and an `Unexpected content type: text/html` message appears on it.